**`Alt+B`, `Alt+F` and `Alt+D` in the Claude Code prompt**

`Alt+B`, `Alt+F` and `Alt+D` work word by word in the Claude Code prompt. `Alt+B` moves the cursor back one word. `Alt+F` moves it to the end of the current word. `Alt+D` deletes to the end of the current word and stores the deleted text for pasting. When the cursor sits between words, `Alt+F` and `Alt+D` reach the end of the next word. On macOS, all three require Option configured as Meta in the terminal.